**Checking which secret store the MCP Inspector is using**

To learn where the MCP Inspector keeps your credentials, open Client Settings, Server Settings or an Add / Edit / Clone server dialog in the web client and read the footer. It names the store, and it switches to a warning for a store that is unreadable, loosely permissioned, unencrypted or held in memory only. In a terminal, watch stderr: falling back from the keychain triggers one warning, and an unencrypted, loosely permissioned or unreadable file triggers another. Each launch of the web client also prints a startup banner containing a `Secrets:` line.